**Does the web page need its own app registration?**

Ines runs infrastructure for a translation agency. Developers there already log in to the self-hosted Claude Managed Agents server from a terminal through single sign-on. Now she is about to register another application in the identity provider for browser logins.

She can skip that registration. The console, the webpage that the server serves at the same address as its API, signs people in through the application that was registered for the terminal login. That application gets the console's address as a second redirect URI.

The single sign-on issuer entry deserves a look, though. The console checks each token against the first entry of `audiences` in the issuer entry. If Ines has several audiences listed there, the terminal-login application's audience must be the first one in the list.